**Changing `system` or `tools` partway through a tool run**

An application that needs to alter `system` or `tools` while the Anthropic Python SDK tool runner is running must decide this when it creates the runner. A default runner holds its conversation in a message thread, and both values stay fixed for the run. The alternative mode, in which every request carries the full history, permits the change. It is selected by passing `thread=False`, as in this call, where `sum` is a `@beta_tool` function:

```python
runner = client.beta.messages.tool_runner(
    model="claude-sonnet-5-6",
    max_tokens=1024,
    thread=False,
    tools=[sum],
    messages=[{"role": "user", "content": "What is 9 + 10?"}],
)
```